**Is there a way to see whether the hooks in my Claude Code mod that can block an action have error handlers?**

Yes. A mod is a plugin whose code registers event handlers, and `claude plugin validate <path> --json` reports on its hooks under `contents`:

- `gatingHooks` (Claude Code v2.1.290 or later) shows whether each hook that can refuse an action, such as a `tool.call` hook, has a `.catch` handler. Each item gives `module`, `pattern`, `hook` and `hasCatch`.
- `modules` (v2.1.326 or later) has one item per hooks module, with fields such as `hooks` and `uses`. It is `null` when it's unknown which code loads.
- `wasm` (v2.1.326 or later) gives the WebAssembly that each hooks module compiles.